Priya has just returned from a week off. Before asking an AI for a summary of what her marketing team decided about the spring campaign, she starts pasting dozens of Slack messages into a separate chat window so that it has the background.

The copying is unnecessary if her team uses Claude Tag, which makes Claude a member of the Slack workspace. Claude reads a channel it has been added to before it answers there, so its reply can build on messages already posted. Priya can go to the campaign channel, add Claude with `/invite @Claude` if nobody has done so yet, and tag Claude with her question about the week's decisions. The answer arrives in the thread, drawn from the channel's own discussion, and her colleagues can see it too.